# Questions about the Connect a gateway dialog in Claude Tag

The **Connect a gateway** dialog belongs to Claude Tag's **Federated agent access** page. Only an organization Owner or an admin with full Claude Tag management permission can connect a gateway.

**What form does the address take?**
It is an HTTPS host alone, like `https://gateway.example.com`. The domain name needs two or more labels, and a path, port, or trailing slash is rejected.

**Can the gateway use an internal host name if I skip the connection check?**
No. The field shows "That host name only works inside a private network. Enter a host name that is reachable from the internet." Skipping the check doesn't let the console register a private address.

**Which other hosts are refused?**
IP addresses are refused. So are Anthropic-owned hosts ("That is an Anthropic address. Enter your own gateway's host name.") and hosts that cloud providers use for token exchange ("That host is reserved for cloud token exchange. Enter your own gateway's host name."). Authorization server token endpoints face the same exclusions.

**Why is a well-formed host such as `https://auth.example.com` rejected?**
A connected authorization server may already hold it as its token endpoint or as its audience, the value that names the server in a token. That happens, for example, when the server's **Issuer URL** is that bare host. The dialog says "That address is registered by a connected authorization server. Enter your gateway's address, or remove the server first." Either enter the host your gateway answers on, or click **Remove** in the server's row of the **Authorization servers** table and then connect the gateway.

**What does "Couldn't connect the gateway. Try again." mean?**
The request failed for an unnamed reason, usually a temporary one. "Couldn't add the gateway to the bundle." means the same. Try once more, and contact your Anthropic account team if the message persists.